**Q: Which import lines go at the top of a Go file that calls Claude?**

A program that uses the Claude API Go SDK draws on two packages:

```go
import (
    "github.com/anthropics/anthropic-sdk-go/v2"
    "github.com/anthropics/anthropic-sdk-go/v2/option"
)
```

The first path ends in `v2`, but the package it provides is named `anthropic`, which is why you write `anthropic.NewClient` and `anthropic.MessageNewParams`. The second path provides `option`, the package that holds client options, meaning the settings you hand to the constructor. `option.WithAPIKey` sets an explicit key, and `option.WithHeader` sets a header such as `anthropic-workspace-id`. Add the `option` import to files that pass client options like these.